API size limit errors from uploaded images were the problem that Claude Code addressed by resizing images before upload. Alongside that change, Claude Code's configuration directory gained support for `XDG_CONFIG_HOME`. Anthropic shipped the image resizing and the configuration directory support together in version 1.0.28 of its terminal coding tool.